**After years of mapping scanner results, my habit is to turn any `status` into OCSF `status_id`. Same for `org_security_control_attestation_updated`?**

Not for this Compliance API Security posture activity. An attestation is something a person states about a security control. No check produced it, so `status` must not be mapped to `status_id` or to any pass or fail value. In the Open Cybersecurity Schema Framework (OCSF) 1.6.0 mapping, copy `status`, the attestation's value, to `entity.data.status` unchanged:

```json
{ "entity": { "data": { "status": "completed" } } }
```

The value from before the change, `previous_status`, goes to a different place: copy it unchanged to `unmapped.previous_status`.